When a Code of Conduct problem or another incident arises in the Model Context Protocol (MCP) community, it is handled by people equipped with moderation tools for GitHub Discussions and Discord. They must already be Members of the project, and their role runs as a parallel track on the Contributor Ladder. The title for this role is Community Moderator.